Access Transparency, the record of Anthropic personnel accessing your data, runs on two clocks. The first is measured in hours: recording starts within 2 hours after the feature turns on. The second is measured in business days: an event reaches your Activity Feed within 2 business days of the access that it records. The first delay applies when Access Transparency is turned on, and the second applies to each event.